**Final text only, under either visibility policy**

Developers hoping to see how a consulted model reasoned its way to a recommendation will not find that in a Claude Managed Agents session. Choosing a model whose output is readable does not change this, because readability covers only the finished guidance. With a redacted model the reasoning is equally absent. Delivering final text and leaving reasoning out is a fixed trait of the advisor feature, the `{"type": "advisor", "model": ...}` roster entry available under the `managed-agents-2026-04-01` beta header.